The Activity Feed of the Compliance API began recording a new kind of change on November 5, 2026: changes to attestations on the **Security posture** page, which sits in claude.ai **Organization settings**. This recording was one part of the Security posture data added to the Compliance API that day. It was in beta, and it applied to Claude Enterprise organizations.